**My code lives on a headless cloud VM. A tutorial says the `ant` CLI signs in by popping open a web page, which obviously can't happen there. Workaround?**

Add `--no-browser`:

```bash
ant auth login --no-browser
```

Plain `ant auth login` is the CLI's one-command sign-in, and it opens a browser-based OAuth flow against the Claude Console. The `--no-browser` flag exists for remote hosts and any other environment that has no local browser. With it, the CLI prints the authorize URL in the terminal. Open that URL on a machine that has a browser, complete the sign-in, and paste the code you get back into the VM's terminal.

If the VM runs an unattended server workload with nobody at the keyboard, choose Workload Identity Federation over interactive sign-in.